The `/customer-research` skill in Anthropic's customer-support plugin gives five signs that finished research should be documented in the team knowledge base. The question has come up before or likely will again; the research took significant effort to compile; the answer required synthesizing multiple sources; the answer corrects a common misunderstanding; or it involves nuance that is easy to get wrong.